# How to list Claude models with Terraform

The Anthropic Terraform provider, which is in public beta, has a data source named `anthropic_models` that returns Claude models in its read-only `items` attribute. `terraform init` installs the provider from the Terraform Registry for a configuration that uses `source = "anthropics/anthropic"`, the only official address.

**1. Start with no arguments.** Both arguments, `max_items` and `model_lifecycle`, are optional.

```hcl
data "anthropic_models" "default" {}
```

This block returns `active` and `deprecated` models. It leaves out `retired` ones.

**2. Know what the three stages mean.** An `active` model is available, open to new adopters and not scheduled for retirement. A `deprecated` model can still be called by organizations that already have access, but it is headed for retirement and closed to new adopters. A `retired` model is no longer available, and inference requests that name it fail; it stays in the catalogue as the historical record of its retirement.

**3. Filter by stage.** `model_lifecycle` takes a list of up to 3 strings and matches models in any of the listed stages. To see retired models you must name `retired` explicitly.

```hcl
data "anthropic_models" "every_stage" {
  model_lifecycle = ["active", "deprecated", "retired"]
}
```

Passing an empty list does not restore the default. An empty list matches nothing.

**4. Cap the result if needed.** `max_items` is a number that sets the most items to fetch.

```hcl
data "anthropic_models" "capped" {
  model_lifecycle = ["active"]
  max_items       = 5
}
```

Leaving `max_items` unset, or setting it to 0, fetches all items.